**Add-to-group call on Claude Enterprise returns 400. The user ID is valid and the person works here. What gives?**

`POST /v1/organizations/rbac_groups/{rbac_group_id}/members` in the Admin API returns 400 in two situations:

1. The person is already in the group.
2. The group is a `scim` group, provisioned by your identity provider, which manages its membership.

To tell them apart, fetch the group with `GET /v1/organizations/rbac_groups/{rbac_group_id}` and read `source_type`. If it says `scim`, make the change in your identity provider. If it says `direct`, list the group's members and look for the `user_id`. Those reads need `read:rbac_groups` on your Enterprise Admin API key. A user who belongs to none of your enterprise's organizations produces a 404 rather than a 400.